Wen's company lists a gateway alias in Claude Desktop on third-party (3P) without saying which Claude model is behind it. Users get no control over thinking for that alias, and Wen wants to know whether she can still govern it centrally.

She can. For an unrecognized ID without `behavesAs`, conversations and sessions never run above the `maxEffort` on its `inferenceModels` entry. When the alias is the default model, they start at `defaultModelEffort`, up to that cap. With only `maxEffort` set, they start at the cap or, in Claude Desktop 20.24353.0 or later, at High if the cap is higher.

```json
{
  "inferenceModels": [
    { "name": "acme-claude-large", "maxEffort": "high" }
  ],
  "defaultModelEffort": "medium"
}
```

This holds on providers other than Amazon Bedrock and Google Cloud's Agent Platform, and on every provider in Claude Desktop 20.24353.0 or later.